**What should I log to diagnose thinking block binding failures?**

*Our Claude API agent occasionally gets "The block is bound to a different conversation." My logs hold only the responses, so I can't tell why.*

Record what you send. This 400 `invalid_request_error` means a thinking block you passed back failed the prefix check, and diagnosing it is a comparison of three parts of the request: `system`, `tools`, and the messages ahead of the failing block. Set their current contents beside what you sent when the model produced that block and look for the difference. The error opens with `messages.{i}.content.{j}`, the position of the first failing block, which tells you the turn to pull up.

For prevention, keep the history append-only. That stops new conversations from failing this way.